An engineer maintaining a Go capacity-planning bot wants Claude's progress shown live while it adds up server counts. He hunts for a flag to set on his existing `NewToolRunner` call.

In the Claude Go SDK, the beta tool runner (the helper that executes tools and manages the loop) streams through a separate constructor, `NewToolRunnerStreaming`. Ranging over `runner.AllStreaming(ctx)` gives one event stream per API call.

```go
runner := client.Beta.Messages.NewToolRunnerStreaming(
	[]anthropic.BetaTool{calculateSum},
	anthropic.BetaToolRunnerParams{
		BetaMessageNewParams: anthropic.BetaMessageNewParams{
			Model:     anthropic.ModelClaudeOpus5_6,
			MaxTokens: 1024,
			Messages: []anthropic.BetaMessageParam{
				anthropic.NewBetaUserMessage(anthropic.NewBetaTextBlock("What is 15 + 27?")),
			},
		},
	},
)

for events, err := range runner.AllStreaming(ctx) {
	if err != nil {
		log.Fatal(err)
	}
	for event, err := range events {
		if err != nil {
			log.Fatal(err)
		}
		fmt.Println(event)
	}
}
```

`calculateSum` is his own tool. Both loops return an `err`, so the code checks it at each level.